**`drawParticipant` in immersive mode and camera mode**

`drawParticipant` in the Zoom Layers API can reach different people depending on the rendering mode. The Zoom plugin's reference in anthropics/knowledge-work-plugins states that immersive mode lets it draw any participant, whereas camera mode restricts it to the current user (self). In camera mode, then, the `participantUUID` passed must be the user's own.

```javascript
// Camera — draw self with mirroring
await zoomSdk.drawParticipant({
  participantUUID: myUUID,
  x: 0, y: 0,
  width: 1280, height: 720,
  zIndex: 1,
  cameraModeMirroring: true  // v5.13.5+
});
```